**`claudeCode.usePythonEnvironment` and `claudeCode.disableLoginPrompt`**

`claudeCode.usePythonEnvironment`, a Claude Code VS Code extension setting with a default of `true`, activates the workspace's Python environment when running Claude. It requires the Python extension. `claudeCode.disableLoginPrompt` defaults to `false`; when turned on, it skips authentication prompts, which is meant for third-party provider setups.

```json
"claudeCode.usePythonEnvironment": true,
"claudeCode.disableLoginPrompt": false
```